**`gcpAuthRefresh`**

`gcpAuthRefresh` is a Claude Code setting that refreshes Google Cloud credentials with your own command. It is grouped under authentication and providers. The scope is `Any file`, so the key can be placed in `~/.claude/settings.json`, `.claude/settings.json`, `.claude/settings.local.json`, or the managed settings that an organization deploys.